**Conciseness and information architecture reviews for a drafted Agent Skill**

Two reviews follow Claude's draft of an Agent Skill (a `SKILL.md` instruction package). The conciseness review checks for unnecessary explanations, with a request such as "Remove the explanation about what win rate means - Claude already knows that." The information architecture review asks Claude to organize the content more effectively, for example: "Organize this so the table schema is in a separate reference file. We might add more tables later."